**Porting notes: taking a Claude API application to Claude Models on Google Cloud (Anthropic managed)**

Claude Models on Google Cloud (Anthropic managed) is the Claude API, run by Anthropic and reached through a Google Cloud project. A team that moves an existing application to it can sort its assumptions into four groups.

*Prompt sizing carries over.* Each model has the same context window here as on the Claude API, so logic that trims documents or conversation history to fit a model's window needs no new numbers.

*Throughput is Anthropic's to set.* Although requests arrive through Google Cloud, Anthropic manages the rate limits. A second constraint, ramp limits, caps how quickly the Anthropic organization's token usage on a model can grow. A cutover plan should account for both the ceiling and the pace of growth.

*Limits are read on the Anthropic side.* People can open the Rate limits page in the Claude Console at `platform.claude.com/spending/rate-limits`, and programs can call the Rate Limits API. The badge on that page reads **Custom tier** for every organization on this offering, whatever usage tier it is really on, so the badge doesn't identify the tier.

*The invoice comes from Google Cloud.* Billing runs through Google Cloud Marketplace. Anthropic meters the usage and reports it to Google Cloud in Claude Consumption Units, each worth $0.01 USD. The charges land on the Google Cloud bill, and no separate invoice comes from Anthropic. Whoever reconciles payments should look for the cost there after the move.